**Troubleshooting: tool confirmations in Claude Managed Agents**

These entries concern `user.tool_confirmation`, the event a client sends to allow or deny a tool call that is waiting for approval, and the `auto` permission policy, under which the server evaluates each call.

**My `user.tool_confirmation` returns a 400.**
Look at `evaluated_permission` on the tool-use event that you referenced. Confirmations are valid only for events where it equals `"ask"`. Any other value causes the request to be rejected with a 400. One way to trigger this is to try to approve a call that the server already denied under `auto`.

**The agent received `Permission to use {tool_name} has been denied.`**
Under `auto`, the server returns this error tool result, flagged `is_error: true`, when it evaluates a call as high-risk. The tool never ran. The session is still running, and nothing your client sends can overturn the denial.

**A call executed and my client was never asked.**
That is the normal path for a call that `auto` finds safe. It proceeds as it would under `always_allow` and bypasses the client. The exception is a custom tool, whose call is delivered to your application marked `allow`. To review every call to a tool before it runs, set that tool to `always_ask`.

**A call is waiting, but no `session.status_idle` event came.**
Check whether the session uses async tools. In that case the only thing held is the call requesting confirmation, and the idle event is not guaranteed. Send the confirmation for the event whose `evaluated_permission` is `"ask"`.